**Postmortem: advisor consultations logged as empty**

*Context.* A team ran a coding agent in Claude Managed Agents (beta) with an advisor, a second model that the session's primary thread consults mid-turn. Their dashboard kept one row per consultation, and some rows showed "no advice" even though advice had been delivered.

*How the rows were built.* For every consultation the platform spawns a thread named `anthropic.advisor`, which terminates itself once the consultation is finished. The dashboard opened a row on `session.thread_created` when `agent_name` was `anthropic.advisor`, and it sealed the row on `session.thread_status_terminated`.

*Root cause.* The handler had been written against the usual sequence:

1. `session.thread_created`
2. `session.thread_status_running`
3. `agent.thread_message_received`, carrying the advice
4. `session.thread_status_idle`, with `stop_reason: end_turn`
5. `session.thread_status_terminated`

That order is typical, and the platform does not promise it. Step 3 can come after step 4 or step 5. Whenever the delivery arrived late, the row was already sealed and the event was discarded.

*A fix that failed.* An engineer tried to detect consultations through `agent.tool_use` and `agent.thread_message_sent`. The change recorded nothing, because a consultation emits neither event.

*Resolution.* The handler now treats idle and terminated as facts about the advisor thread's lifecycle and nothing more. A row is marked as advised only when an `agent.thread_message_received` event arrives with `from_agent_name` equal to `anthropic.advisor`, and rows accept that event after termination.

*Follow-up.* Someone proposed adding a stand-in agent named `anthropic.advisor` to the roster for rehearsals. The idea was dropped: an enabled advisor reserves the name, and listing an agent under it returns a 400.